**Zero data retention reaches further than I thought**

*Q: I always figured zero data retention had nothing to do with connector paperwork. So our organization, which has it, can submit a connector in the Claude Console for the Continue with Claude sign-up like anybody else, right?*

No, the setting matters here. When a Claude Console organization has zero data retention, submitting connectors in the Console isn't possible for it. Contact Anthropic support instead.

This applies to sign-up from your connector, where a dialog box in Claude offers **Continue with Claude** to people adding your connector. Anthropic turns that dialog box on for a listing only after you ask. Zero data retention isn't alone in blocking Console submission: HIPAA readiness and a customer-managed encryption key do so too. Signing in with Claude is in beta, so this behavior can change.